Amara runs IT for a choir that rehearses online. She is writing a small Linux helper that should appear in the call under a friendly name, supply the meeting's password, and arrive with camera and microphone off.

The Zoom Meeting SDK for Linux has a struct for these join details, `JoinParam4WithoutLogin`. As shown in the Linux reference of the partner-built Zoom plugin (anthropics/knowledge-work-plugins), it includes these fields:

```cpp
UINT64 meetingNumber;               // Meeting number
const zchar_t* userName;            // Display name
const zchar_t* psw;                 // Meeting password
const zchar_t* vanityID;            // Personal link name
const zchar_t* customer_key;        // Customer key
const zchar_t* webinarToken;        // Webinar token
bool isVideoOff;                    // Start with video off
bool isAudioOff;                    // Start with audio off
```

Amara puts the meeting number in `meetingNumber`, the display name in `userName` and the password in `psw`. Setting the booleans `isVideoOff` and `isAudioOff` starts the helper with video and audio off. The string fields use `const zchar_t*`, while the number is a `UINT64`.